Training finished overnight, and a rotation student cannot tell whether the model she fitted to her merged samples settled properly or overfit. The scvi-tools skill in Anthropic's bio-research plugin has her look at the training curves. scVI, the batch-correction model, keeps ELBO values in `model.history`, under `elbo_train` for the training data and `elbo_validation` for the validation data. The skill's scRNA-seq integration reference plots both against epoch on one set of axes:

```python
import matplotlib.pyplot as plt

fig, ax = plt.subplots()
ax.plot(model.history["elbo_train"], label="Train")
ax.plot(model.history["elbo_validation"], label="Validation")
ax.set_xlabel("Epoch")
ax.set_ylabel("ELBO")
ax.legend()
```

The curves should show convergence without overfitting. That is the check she makes before using the model's output for clustering and visualization.